Custom roles are how a HIPAA organization leaves members out of **Chat and Cowork unified** while setting up Claude Science (beta). Before the setting is turned on, each such member gets a custom role with the features they need, has their role set to **Custom**, and is checked so that none of their custom roles includes **Chat and Cowork unified**. When turning it on, the Owner unchecks custom roles that shouldn't get it and makes sure the rest include **Chat** and **Code execution and file creation**. Editing a role changes it for everyone who has it.